**Model Garden and regional model availability**

Model Garden (cloud.google.com/model-garden) is one of two places to check which Claude models a region offers on Claude Models on Google Cloud (Google managed). Search it for "Claude" to see what is available. The second place is Google Cloud's "Anthropic Claude models on Agent Platform" page. The check is needed because this offering, which Google operates as part of Agent Platform, makes different Claude models available in different regions.